**Q: What goes in `kubeDnsUpstreamIP`, and do I even need it? Setting up self-hosted Claude Managed Agents sandboxes on GKE.**

You need it only if the cluster uses NodeLocal DNSCache. Print the address:

```bash
kubectl -n kube-system get svc kube-dns-upstream -o jsonpath='{.spec.clusterIP}'
```

Then add this line to `cma-values.yaml`, the file that also has `platform: gke`:

```yaml
gke: {dns: nodeLocalCache, kubeDnsUpstreamIP: <address>}
```

A cluster on Cloud DNS for GKE, which Autopilot clusters use, takes a shorter line with no address:

```yaml
gke: {dns: cloudDns}
```

Add whichever matches your DNS setup before you install the sandboxes chart.